**Decision guide: prompt, run or ignore a Managed Agents tool call**

A Python client for Claude Managed Agents sees three kinds of tool-use event: `agent.custom_tool_use` (a tool your code executes), `agent.tool_use` (a built-in tool) and `agent.mcp_tool_use` (an MCP tool). Anthropic's reference loop (Python 3.11+, `anthropic` 2.19.0+) tracks all three and chooses an action for each.

**Find the state.** The loop looks in its `states` dictionary and falls back to the call's `evaluated_permission`. An entry appears there when a processed `user.tool_confirmation` arrives, and `setdefault` keeps only the first. A result event overwrites the entry with `"closed"`:

| Result event | Matched by |
|---|---|
| `user.custom_tool_result` | `custom_tool_use_id` |
| `agent.tool_result` | `tool_use_id` |
| `agent.mcp_tool_result` | `mcp_tool_use_id` |

**Pick the step.** Here `confirm` prompts the user and `run` executes the tool.

```python
def next_step(call):
    state = states.get(call.id, call.evaluated_permission)
    if state == "ask":
        return confirm
    if call.type != "agent.custom_tool_use" or state in ("deny", "closed"):
        return None
    if state == "allow":
        return run
    raise RuntimeError(f"Not running {call.id}: its permission is {state}")
```

- If the state is `ask`, prompt, whichever of the three tool types it is. The answer goes out as a `user.tool_confirmation` event whose `tool_use_id` is `call.id` and whose `result` is `"allow"` or `"deny"`.
- If the state is `allow` and the call is a custom tool, run it.
- If the state is `allow` on a built-in or MCP call, do nothing locally.
- If the call is denied or closed, do nothing.
- If a custom call carries any other permission value, raise rather than execute it.

For a custom call marked `ask`, approval takes two rounds. The client sends `allow`, and the tool starts only after that confirmation comes back processed and sets the state. Should someone else's `deny` be processed earlier, that denial is the decision.